**`content-type` on gateway responses to Claude Code**

`content-type` is a response header whose correct value depends on the API format a Claude Code gateway exposes. On streamed responses in the Anthropic Messages format, the gateway should return `text/event-stream`. On responses in the Amazon Bedrock format, it should return `application/vnd.amazon.eventstream` and leave the value unmodified. The Amazon Bedrock case is strict, because a different type there fails the request.